Which Security posture requests end up recorded, and which do not qualify? A request that omits the required `anthropic-version` header fails the version check, and one with any query parameter attached is ruled out too. A request that gets through the key, scope, and version checks without a query parameter qualifies no matter how it ends. For parent-organization keys and for single-organization keys on Claude Enterprise, the Compliance API records each qualifying request as one `compliance_api_accessed` activity.